# Distributing a Claude Code gateway configuration through managed settings

An LLM gateway sits between Claude Code and the model provider and forwards each request upstream. Every developer machine needs two things to use one: the gateway's address and a credential. An administrator can deliver both centrally in a managed settings file, pushed to machines by MDM, registry policy, or configuration management.

```json
{
  "env": {
    "ANTHROPIC_BASE_URL": "https://llm-gateway.example.com"
  },
  "apiKeyHelper": "/usr/local/bin/get-gateway-key"
}
```

Environment variables belong in the `env` block. `ANTHROPIC_BASE_URL` sends model requests to the gateway, and any conditional gateway variable, such as `ANTHROPIC_CUSTOM_HEADERS`, joins it in that same block.

The `apiKeyHelper` setting names a command that fetches the key. All machines receive the same command, yet each one ends up with its own key, because the command authenticates to the organization's secrets store as the local developer. The alternative is to hand each developer a key through the existing secrets process and have them set `ANTHROPIC_AUTH_TOKEN` themselves.

The file has limits. In an organization that also uses server-managed settings, those settings can take precedence over the file, and its `apiKeyHelper` and `ANTHROPIC_BASE_URL` can then stop applying.

Three environments need delivery of their own:

- **Desktop app.** It takes gateway routing from its third-party inference configuration. Deploy that file through MDM next to the managed settings so that desktop sessions also go through the gateway.
- **CI runners.** Set `ANTHROPIC_BASE_URL` and the credential in the runner's environment.
- **WSL on managed Windows machines.** WSL reads the Windows managed settings only when `wslInheritsWindowsSettings` is `true`.